The Kubernetes tier of the Claude Agent SDK hosting cookbook lists five prerequisites. kind provides a local Kubernetes cluster in Docker. kubectl is used for applying manifests and inspecting the cluster, and docker builds the container images. `openssl` generates the TLS certificate for the egress proxy, the component that relays agent traffic to Anthropic's API. Finally, `ANTHROPIC_API_KEY` has to be set as an environment variable.